**`next()` over `message.content` for answer validation**

`next()` with a filter on `block.type` picks the first `text` block out of a Claude Messages API response in Python, wherever it sits, and yields `None` when there is none. `.strip()` trims whitespace. A membership test then raises on anything other than the allowed letters. Here `message` is the object returned by `messages.create`.

```python
answer = next(
    (block.text.strip() for block in message.content if block.type == "text"), None
)
if answer not in ("A", "B", "C"):
    raise ValueError(f"Unexpected answer: {answer}")
```